**Filter events** is the search box on the transcript in the Console session viewer for Claude Managed Agents, a tool for Developers and Admins only. It matches on ID, type, tool name or text, and Enter steps between the matches. The transcript that it searches is grouped by model request and shows thinking, tool calls with their inputs and results, and streaming text. You can copy the transcript or download it as JSON, and an active filter makes that export a filtered one.